A change to a clinic's practice-area guide reaches students on their next clinic command for that practice area, because the student-facing skills consult the guide before producing anything. The supervising attorney makes such a change either by editing the guide file by hand or by re-running the authoring skill to revise part of it. A clinic that works in several areas can hold multiple guides, with one per practice area. The authoring skill is `/legal-clinic:build-guide`, found in the legal-clinic plugin of Anthropic's claude-for-legal repository.